Marisol runs professional development at a community college. A faculty group has asked her for a short resource on one problem: their students type a single request into an AI tool, take the answer, and leave. The faculty want to teach students how to work with an AI from one exchange to the next.

The Claude Academy course "Teaching AI Fluency" addresses this in its third lesson, "The Description-Discernment loop". The lesson takes 30 minutes. It covers how to teach the moment-to-moment craft of building cognitive environments, meaning working contexts in which humans and AI collaborate effectively. It includes a video, key takeaways, a lesson-planning exercise estimated at 10 minutes, and reflection questions. Marisol can schedule the lesson as a half-hour session, noting that its exercise continues an AI conversation begun in Exercise 2.